Claude Code became available in Anthropic's iOS app as part of the research preview of Claude Code on the web, announced on October 20, 2025. The aim was to let developers explore coding with Claude on the go. Anthropic called the mobile version "an early preview" and said that it hoped to quickly refine the mobile experience based on feedback from users.